**Questions and answers on auditing Files API activity**

*Where can I see who uploaded, downloaded or deleted files?* That depends on how the requests are made. For operations from the Claude Console, a CLI sign-in or a Developer API key, the record is the Activity Feed of the Compliance API, provided your organization has the Compliance API on.

*Which activity types should I look for?* There are three:

- `platform_file_uploaded` for `POST /v1/files`
- `platform_file_content_downloaded` for `GET /v1/files/{file_id}/content`
- `platform_file_deleted` for `DELETE /v1/files/{file_id}`

*Will listing files or reading metadata appear?* No. The Activity Feed leaves out both list requests and metadata retrieval.

*Can I turn the Compliance API on today and read last month's activity?* No. Operations that happen while it is off are never recorded, and the missing records cannot be recovered. Enable it before you depend on the trail.

*What about the cloud platforms?* Use the provider's logging. Claude Platform on AWS needs AWS CloudTrail data events turned on. Claude Models on Google Cloud (Anthropic managed) needs Data Access logs in Cloud Audit Logs. The Google Cloud logs can miss actions taken in the Claude Console, so for those, turn on the Compliance API and consult its Activity Feed.

*Does a log limit who can use a file?* Access follows the workspace. A file belongs to the workspace it was uploaded in, and any request in that workspace can reference it. For that reason, file IDs from untrusted sources should never be accepted, whichever logs are enabled.